**Seeing the steps between question and answer**

Jonas is debugging an assistant for a ferry operator. It gives odd final answers about sailing conditions, and he sees only the last message, not what happened along the way.

The Anthropic TypeScript SDK's beta method `anthropic.beta.messages.toolRunner()` returns a `BetaToolRunner`, the object that invokes runnable tools automatically. Awaiting it immediately gives only the final message. To process intermediate messages or control the conversation flow, Jonas keeps the runner in a variable and iterates through it with `for await`. After the loop, `await runner` gives the final result.

```ts
const runner = anthropic.beta.messages.toolRunner({
  model: 'claude-sonnet-5-6',
  max_tokens: 1000,
  messages: [{ role: 'user', content: 'What is the weather in San Francisco?' }],
  tools: [weatherTool],
});

for await (const message of runner) {
  console.log(message);
}

console.log(await runner);
```

Here `anthropic` is his client and `weatherTool` is a runnable tool made with `betaZodTool`. Each message is logged as it arrives.